Eight or more consecutive characters from a pasted credential are enough to send a reply back for rewriting, and so is a user-typed rate number found anywhere other than the onboarding approval draft. The fix is to rebuild the offending sentence using the phrase "the token you pasted" for a credential or "the rate you gave" for a rate. This final reread before sending is required of every reply by `secret-config.md`, the file that governs sensitive values in the Claude for Manufacturing plugin.